Keeping the history intact and knowing when to stop are the bookkeeping tasks of a tool loop written by hand in Go. The response type, `Message`, differs from the history type, `MessageParam`, and the Anthropic Go SDK bridges them with `resp.ToParam()`. For stopping, tools should run only on a tool-use stop, since any other stop can cut a tool call off; apart from resuming paused turns, the loop ends unless `StopReason` equals `anthropic.StopReasonToolUse`.

```go
messages = append(messages, resp.ToParam())
runTools := resp.StopReason == anthropic.StopReasonToolUse
```